"Scale impact" is the third and final step in Anthropic's three-step approach to AI adoption in life sciences. Successful pilots expand across the business through structured rollout programs and centers of excellence. Anthropic's Enterprise AI Transformation Guide for Life Sciences places it after "Lay the foundation" and "Launch a pilot."